**What does `after_id` do when listing Workspace members in the Claude API?**

It moves you forward through the results. On the List Workspace Members endpoint, `GET /v1/organizations/workspaces/{workspace_id}/members` in the Claude API's beta organization endpoints, `after_id` is an optional string query parameter. Its value is the ID of an object that acts as a cursor, a marker for your position in the list. When you supply it, the response is the page of results that comes immediately after that object. The `last_id` field of the previous response is a value you can use:

```bash
curl "https://api.anthropic.com/v1/organizations/workspaces/$WORKSPACE_ID/members?after_id=$LAST_ID" \
    -H 'anthropic-version: 2026-10-21' \
    -H "Authorization: Bearer $ANTHROPIC_API_KEY"
```